"Executor? Advisor? I keep seeing both words around the Claude API's advisor tool and can't tell which is the model I already call. Explain like I started last week."

The executor is the model you already call, the one set at the top level of the request. The advisor is a second model, and you name it on the advisor tool's own definition instead of on the request. In the Go SDK, the executor goes in `Model` on `anthropic.BetaMessageNewParams`, and the advisor goes in `Model` on `anthropic.BetaAdvisorTool20260301Param`.

One rule ties them together: the advisor must be >= the executor. When a pair breaks that rule, the API rejects the request with a 400 status. The advisor tool is in beta, so the Go call goes through `client.Beta.Messages.New` with the advisor beta flag included.